`web_tools.blocked_domains` can't be combined with `web_tools.allowed_domains` on a self-hosted Claude Managed Agents server. The first blocks the domains it lists, the second limits agents to the listed domains and their subdomains, and the operator picks one as the server-wide list. Neither has any effect on where search queries go: each query is still sent to the search service that the inference provider uses.